**Context overflow with many MCP tools in Managed Agents 0.20.0**

A session on self-hosted Claude Managed Agents 0.20.0 ends if a model request overflows the context window. Agents with many MCP tools deserve a check for this, along with a check on spending, because the release can add up to 256 KiB of extra content to every model request. Trim each agent's enabled MCP tools to the ones it requires. The extra content in question is the input schemas of those MCP tools.